**I want Claude under my new email address. What's the whole process, start to finish?**

Since a Claude account's email can't be changed at this time, you switch to a new account and close the old one in three steps:

1. **Cancel your paid plan**, if you have Pro or Max, under Settings > Billing. Do it at least 24 hours before your next billing date to avoid another charge.
2. **Get your phone number unlinked** from the old account by asking the Support team, if you want to verify the new account with the same number.
3. **Delete the old account** under Settings > Account.

Deletion is permanent and you lose access to saved chats, so export your Claude data first if you want to keep it.